Two teams at a payments company call Claude through hand-rolled HTTP code: the ledger team in Java and the infrastructure team in Go. An architect reviewing the code finds comments dismissing the official client libraries as "alpha only" and wonders when that was written.

The comments fit late 2024. Anthropic released official Java and Go SDKs for the Claude API on December 17, 2024, both in alpha. The Java SDK moved from alpha to beta on January 31, 2025, then to its first stable release on March 31, 2025. The Go SDK went from alpha to beta on March 31, 2025, and reached its first stable release on May 22, 2025. Each team can replace its custom wrapper with the official library for its language, found at `github.com/anthropics/anthropic-sdk-java` and `github.com/anthropics/anthropic-sdk-go`.